The requests channel at Mei's e-commerce company never empties, and she spends each morning working through questions posted since the day before. She wants a first pass waiting for her, while still checking each answer before it is sent.

A scheduled task in Claude Cowork does this. She creates a recurring task by typing `/schedule` in the prompt or by opening Scheduled in the Cowork sidebar:

```
/schedule Every hour, check #analytics-requests for new questions, run /write-query on each one, and write the draft answer to Analytics/Inbox/<thread-id>.md for me to review before it goes back.
```

`/write-query` is the Data plugin skill that reads the warehouse model, writes the SQL and answers the business question. The task runs it on each new question and saves a draft per thread, so Mei reviews the answer before it goes back to the asker.